Amounts written with a currency code like AUD rather than a bare symbol, in Expected, Low and High columns for the 30-, 60- and 90-day net, form the center of the forecast that an owner sees in chat. Above the table sit a title with the date range, the connectors used, and the opening balance with its date; when no balance is available, that line says "none on file — net change only". Below it, short bullets appear under "⚠ Risks flagged: <count>". Claude builds this layout when running cash-flow-snapshot, a skill in Anthropic's small-business plugin.